**The `clinical-note-extract` skill**

`clinical-note-extract` is a skill in Anthropic's Claude for Healthcare plugin, listed for providers and researchers. It extracts structured data from clinical notes with span-level provenance, which means extracted values are traced back to the spans of note text they came from. The skill belongs to an experimental plugin that is not validated for clinical use and is not a medical device.